**Reaching a go, wait or stop decision on a migration**

Sketching a complete migration plan does not commit a team to carrying it out. Anthropic's Claude Code Migration Kit allows three outcomes, namely migrate now, later, or don't, and treats the last as legitimate. The decision comes paired with one fact, not discoverable from the repository, that would overturn it, plus a way to verify that fact in under a day. An account of the material read and the commands run finishes the document. This is how the feasibility prompt (00) tells Claude to conclude its report.